**Paying for and managing a Claude subscription purchased via an app**

Someone who bought Claude Pro, or another subscription to an Anthropic consumer service, through an app may want to know which terms address payment and subscription management. Anthropic added clarity on those points for app purchases in a revision that came into effect on May 1, 2024. That revision was an update to the Consumer Terms of Service.